**The thread says `end_turn` and the session says `budget_reached`. Which one do I believe?**

Both are accurate, but the session-level `stop_reason` is the one that tells you a Claude Managed Agents (beta) session paused at its budget. The mismatch appears when a thread's final model request does two things at once: it crosses the spend cap and it completes the thread's turn. That thread reports `end_turn` on its own `session.thread_status_idle` event, because its turn did finish. The session still reports `budget_reached` on `session.status_idle`. Code that detects budget pauses should therefore read the session's `stop_reason` rather than rely on what individual threads report.